Ines has finished the Entra ID app registration for her nonprofit's Claude rollout: the permission is added, admin consent is granted, and both IDs are recorded. Her checklist still shows one unticked line about giving the caseworkers access to the Azure resource itself, and she wonders whether it is optional.

That line is a required part of in-app Entra ID sign-in for Claude Desktop on 3P (third-party) with Microsoft Foundry. The users or groups who will sign in must be granted a role on the Microsoft Foundry resource that permits inference, meaning running requests against the deployed Claude models. **Cognitive Services User** is an example of such a role.

The role is granted on the Microsoft Foundry resource, separately from the settings on the app registration. Because groups are accepted as well as individual users, Ines can grant it to a group containing her caseworkers.